**Scheduled deployments on a self-hosted server: the basic model**

A scheduled deployment in self-hosted Claude Managed Agents runs an agent at set times, so recurring work gets done without a person starting it. Each execution is called a run, and your server opens a new session for every run. The feature suits jobs that repeat, a nightly report being the typical case, and teams that would rather not maintain their own scheduler. To use the self-hosted product at all, you request access through your Anthropic account team.

Creation follows the same procedure as on the hosted service. The one preliminary step is to point your client at your own server. The self-hosted server is stricter about what a scheduled deployment may contain, however. User messages are the only initial events that it accepts, and memory stores are the only resources. A scheduled job that depends on a repository or an uploaded file therefore can't be set up this way.

Because each run is a separate session, sessions pile up over time. The server doesn't archive the session when a run finishes. On Kubernetes, every finished session holds on to a 10 GiB volume unless you change `sandbox.workspace.size`. A nightly report at that size leaves one more volume behind each night, while an hourly schedule adds 240 GiB a day. That storage stays in use until you free the sessions' volumes.